**Why a `wait` call can appear when nothing is running**

A tool loop that uses async tools in the Claude API may receive a `wait` call at a moment when no slow job is in progress. The loop must still answer it. Forced tool use, where it's allowed, can lead to such a call too: `tool_choice` set to `any` may select it, and `tool_choice` set to `tool` may name it directly. Both behaviors come with declaring the `wait_20261101` wait tool, which is available to Claude in every response and counts as one of the request's tools. Async tools require a model that supports them.